# Decision guide: can this Plugins API request be sent again?

The Plugins API manages plugins for Claude Enterprise organizations. Whether a failed request can be repeated depends first on the status and then on the kind of request.

**Did it return `429`?** Wait the number of seconds in the `retry-after` header, then retry. This holds when a rate limit refused the request. It also holds when an upload, a served-version change, or a marketplace validation met a brief shortage of service capacity, and when an upload exceeded the organization's content-scan rate.

**Did it return `500` or `503`, or was the response lost?** Decide by request:

| Request | Decision |
| --- | --- |
| A read or a marketplace validation | Safe to repeat. |
| Changing the served version, which is the version members get | Safe to repeat. |
| Setting an installation setting or a marketplace default | Safe to repeat. |
| Deleting a plugin or removing an installation setting | A repeat returns `404` if the first request succeeded. Treat that as success if the IDs in the request are right. |
| Uploading a plugin or a version | The upload might have been stored, so do not resend it blindly. |

A `503` is usually temporary. For a request that is safe to repeat, retry with backoff and stop at a limit that you choose.

**Was it a `503` with `x-should-retry: true` on an installation-setting write?** An installation setting controls who can use an organization-owned plugin, for the whole organization or for one group. When several such writes for the same plugin arrive at the same time, some can get this answer. They are safe to send again after a second or two. To avoid the collision, send the writes for one plugin one at a time. This behavior is separate from the rate limits.